**I'm looping over Claude Managed Agents session events in Java, and they come in lots of types: agent messages, tool uses, status changes. Is there one way to get the ID whatever the type is?**

Yes, go through the raw JSON. In the Anthropic Java SDK, where Managed Agents lives under `client.beta()`, the `id` field shared across event variants is read from the event's `_json()` value. Convert that value to an object map and pull out `id` as a string:

```java
import com.anthropic.core.JsonValue;
import java.util.Map;
import java.util.Optional;

Optional<Map<String, JsonValue>> obj = event._json().orElseThrow().asObject();
String id = obj.orElseThrow().get("id").asStringOrThrow();
```

The same two lines work for events listed from history and for events arriving on the live stream, so they suit deduplication after a reconnect.